# Troubleshooting Message Batches on Claude Platform

These entries cover the beta Create a Message Batch endpoint, `POST /v1/messages/batches`, and the `BetaMessageBatch` object that describes a batch.

**The create call fails with 400, 403 or 429.** Look at `error.details.error_code` in the response body. In addition to the general HTTP errors that any method can return, this endpoint has six specific codes:

| HTTP status | `error.details.error_code` |
|---|---|
| 400 | `claude_code_key_creator_not_member` |
| 400 | `cmek_key_disabled` |
| 400 | `organization_on_hold` |
| 400 | `workspace_human_review_disabled` |
| 403 | `linked_billing_required` |
| 429 | `enforced_spend_limit_reached` |

Four codes share status 400, so log the code as well as the status.

**`request_counts` shows every request as `processing` for hours.** This is expected. The field tallies requests by status. Each request begins as `processing` and moves to another status only when processing of the entire batch ends. The tallies always add up to the number of requests in the batch.

**`ended_at` and `results_url` are null.** Both fields are specified only once processing ends. That happens when every request has succeeded, errored, been canceled or expired, so a single unfinished request keeps both empty.

**Answers are attached to the wrong inputs.** The `.jsonl` file behind `results_url` carries no guarantee of request order. Code that pairs the fifth result with the fifth request can mismatch them. Join on `custom_id`, the developer-provided ID that each request carries and that must be unique within its batch.